**`Promise.all` over browser tool calls?**

*To save time I fire all of a turn's `toolResult` calls at once with `Promise.all`. Any downside? And should my Python port await too?*

The downside is that you can't stop at the first failure, which the browser use tool requires. Anthropic's TypeScript example for the beta browser toolset awaits each call in order inside a `for...of` loop and inspects the result before moving on:

```typescript
const result = await browser.toolResult(call);
failed = result.is_error === true;
results.push(result);
```

A result whose `is_error` is strictly `true` marks that call as failed, and the turn's remaining calls are then answered without being run. As for the port, the Python example uses no `await`. It calls `result = browser.tool_result(call)` directly and checks `result.get("is_error")`.